`SandboxRunner`, defined in `src/runner.ts`, is the per-session runner of the claude-quickstarts Cloudflare Worker self-hosted sandbox demo, with one Durable Object for each session. It runs the TypeScript SDK's `toolRunner()` detached, using `ctx.waitUntil`. In parallel it heartbeats the lease on the work item, and when it exits it force-stops that work item.